Two Claude models compared "at their defaults" may be running at different effort levels, which matters when reading benchmark results. A default of `medium` belongs to Claude Haiku 5.5 and Claude Opus 5.5. A default of `high` belongs to Claude Fable 5.1 and Claude Sonnet 5.5, and to Claude Fable 5.2 when it is called through the Messages API. Each model sets its own default effort, so switching models can change the level in use.